**When a pending managed-settings consent prompt appears**

A consent prompt for managed settings that was waiting while Claude Code was being installed or updated got held back and shown at the next interactive session. That timing dates from August 25, 2026, when release 2.1.246 replaced the earlier behavior of prompting mid-command. The commands affected by the deferral were `claude install` and `claude update`.